**Claude Agent SDK repositories on GitHub**

`anthropics/claude-agent-sdk-typescript` is the GitHub repository for the TypeScript version of the Claude Agent SDK, and `anthropics/claude-agent-sdk-python` is the one for the Python version. Each holds a `CHANGELOG.md` covering SDK updates, bug fixes, and new features. Each also has a GitHub issues page, where bugs or problems with that language's Agent SDK are reported.